When a single agent is not enough for the work, a Claude Managed Agents developer has three things to prepare. The session gets a budget, because each agent in a run uses tokens. The system prompt gets a sentence naming the kinds of tasks that warrant a workflow run. The agent config gets the setting below, which enables what the platform calls dynamic workflows:

```yaml
multiagent: {type: "multiagent_20261001", workflows: {type: "enabled"}}
```